One tool is all that the O'Reilly plugin lists in the Claude marketplace. The plugin's stated purpose is to let users discover O'Reilly's expert learning content by telling Claude what they are looking for, with recommendations that cover books, video courses, upcoming live events, curated learning plans and more. The name of that lone tool is `search_oreilly_content`.